**Q: A background MCP task in Claude Code asked me a question and I hit Esc. Did that send a refusal to the server? Can I still reply?**

You can still reply, and nothing was sent. Claude Code 2.1.325 (November 13, 2026) changed Esc on a background MCP task's question to mean "answer later." Pressing it sends no response to the MCP server, and the question stays in `/tasks`. Open `/tasks` when you're ready and you'll find it waiting. If you meant Esc as a way to say no, note that on this version it only postpones the question and the server hears nothing from you.